A corporate development manager checks a slide comparing her company with its rivals. One rival from her research is missing, one revenue figure comes from an earlier year, and the check marks seem to mean different things in different rows.

Each problem is covered by the content mapping reference (`slide-templates.md`) in the pitch-deck skill of the Pitch Agent plugin, part of Anthropic's anthropics/financial-services repository on GitHub. For competitive landscape slides, where competitors are compared in a table, it says to include all competitors from the source data, to compare features on consistent criteria, and to take financial figures from comparable periods.

Its verification questions test the result: whether all competitors are represented, whether financial figures are from the same time period, and whether ✓/× usage is consistent and accurate. She restores the missing rival, aligns the periods and rechecks every ✓ and × against her research.